Every new hire on a hospital supply company's reporting team makes the same double-counting mistake in their first month, and the team's supervisor is tired of catching it in review. The domain template in the data-context-extractor skill of Anthropic's Data Analyst plugin reserves a section for such traps, called Common Gotchas. It is a numbered list of pitfalls, each with an explanation and room to set a mistaken approach beside the correct one:

```markdown
1. **[GOTCHA_1]**: [EXPLANATION]
   - Wrong: `[INCORRECT_APPROACH]`
   - Right: `[CORRECT_APPROACH]`
```

The supervisor names the mistake, explains it, and pastes the faulty expression after "Wrong" and the fix after "Right". The tips that accompany the template say to "Document the gotchas prominently" and give the reason: "These save the most time".